**A tutoring session whose difficulty shifts**

A tutoring app might open with hard proofs, move to quick vocabulary checks, and then return to proofs, all in one Claude conversation. It wants a different effort level for each stretch without giving up the prompt cache. The Claude API handles this by accepting a system message that sets the level for the turns ahead, with no edit to the top-level effort value of the request. The feature is named per-message effort, and it is in beta on select models.